**Q: I work in finance. Has anyone reported real time savings from using Claude's Skills on accounting work?**

One customer quoted in Anthropic's announcement of Agent Skills did. Skills are folders of instructions, scripts, and resources that Claude loads when needed, and this customer said they streamline its management accounting and finance workflows. By its account, Claude processes multiple spreadsheets, catches critical anomalies, and generates reports using the customer's own procedures.

On time saved, the customer said: "What once took a day, we can now accomplish in an hour." That figure is the customer's own report about its workflows.